**Why a Notion file link stops working**

About 1 hour is how long a Notion-hosted URL lasts before it expires, and the remedy is to re-fetch the block that contains it. Such URLs appear in payloads of the form `{type:"file", file:{url, expiry_time}}`. The alternative form, `{type:"external", external:{url}, caption}`, is the only one the Notion API accepts at creation time. According to Anthropic's notion-api skill in claude-tag-plugins, these two forms and their rules apply to five block types: `image`, `video`, `audio`, `file` and `pdf`.